Marcus teaches high school chemistry in Arizona, and his school has not adopted any AI tool. He wants to try one on his own and asks what he would get without paying. Anthropic's Claude for Teachers has a plan for individual US K-12 teachers, serving verified teachers across US school systems, and its price is listed as free. The plan has four listed parts. It provides a free account with access to premium Claude features. It includes Skills for teaching workflows, with lesson planning and differentiation already built in. It offers connectors to evidence-based curriculum, including Learning Commons, which gives Claude access to academic standards across all 50 states. It also states, "Models are never trained on your conversations." Extra usage limits apply, and Anthropic may change prices and plans at its discretion.